Three checks help when members see no routing option in unified Claude even though the organization has enabled it. Look under Organization settings > Members to verify that the people testing have a "Custom" role. Ask them to reload Claude. Make sure Efficient mode is turned off and saved. The entry they should then look for in the model picker is "auto," which runs the model router, an Enterprise plan beta feature.